**Which turn should the advisor reminder go in?**

Anthropic's example agent loop for the beta advisor tool starts with turn 2. The advisor tool lets an executor model consult a stronger advisor model, and the nudge is a user message reminding the executor to do so. The Python example controls the timing with a constant in your own code:

```python
NUDGE_TURN = 2  # inject before this assistant turn if no advisor call yet
```

`NUDGE_TURN` names the assistant turn before which the reminder is inserted, and the reminder goes in only when no advisor call has happened so far. With the default of 2, it typically lands at a useful moment: the executor has oriented itself on the task but hasn't yet committed to an approach.